Claude Tag's Bundle plugins endpoints fit three jobs: holding the list of plugins that Claude loads in Slack under version control, handing a plugin to a team from a pipeline, and making a plugin stop loading in Slack. A Bundle gives Claude tools in the channels and workspaces it's attached to. Uploading a plugin or editing its contents is a different job, done with the Plugins API. The Claude Tag API is in beta and limited to Claude Enterprise organizations.